Count the browser `tool_use` blocks in Claude's turn, then count the `tool_result` blocks in the `user` message you are about to send. If the second number is smaller, the Claude API will reject the request. A likely cause is a loop that exits at a failed action and answers nothing after it, although skipped calls need results too. This rule, along with executing the calls in order, applies to any application that handles `browser_toolset_20260801` (browser use) calls itself.